Invoices, quotes, sales orders and purchase orders can be produced from details typed into a conversation with Claude. After Claude creates one, the person checks it inside the accounting application and only then sends it. That sequence of chat, review and send is how the Claude marketplace listing for the Zoho Books plugin describes its "Create sales and purchase transactions" feature, with the review happening in Zoho Books itself.